Requests that begin with the same prompt prefix as a recent request can be processed faster and at lower cost when Claude Platform reuses that prefix from a cache. Cached content lasts 5 minutes by default and is refreshed without extra charge whenever it is used, or it lasts 1 hour for a higher cache write price. The feature is prompt caching.